**Q: I believe I can hand GPL v3.0 software to several parties in one deal and give only some of them a patent license. That license stays with them, correct?**

It does not. Under section 11 of the GNU General Public License v3.0, which the anthropics/skills repository reproduces in THIRD_PARTY_NOTICES.md for FFmpeg 7.0.2, the patent license spreads. Suppose that, in a single transaction or arrangement, you convey a covered work or procure its conveyance, and grant some receiving parties a patent license authorizing them to use, propagate, modify or convey a specific copy. That license is then automatically extended to all recipients of the covered work and works based on it. A patent license here means any express agreement or commitment not to enforce a patent.